A wedding planner has finished writing her vendor-email instructions for Claude, plus a folder of templates. She selected all the files, compressed them, and wonders whether the archive is ready to upload.

It isn't. A custom Claude skill is packaged as a ZIP file whose root is the skill folder itself. The folder name must match the skill's name. The correct layout looks like this:

```
my-skill.zip
└── my-skill/
    ├── skill.md
    └── resources/
```

Her archive has the files directly in the ZIP root, which is incorrect. Placing the skill folder inside a subfolder is also incorrect. She puts skill.md (the skill's core instruction file) and resources/ into a folder named after the skill and zips that folder. Skills are available on Free, Pro, Max, Ultra, Team and Enterprise plans, with code execution enabled.